A Claude Code mod may want to decide which hooks to register only after a fetch or an MCP call. That became possible on December 3, 2026, when version 2.1.335 supported calling `on()` from within the mod's `session.start` hook. A mod may also need to learn who sent a Stop and how that Stop arrived. The same release supplied this through `source` and `via` on the `session.stop` event.